A buyer at a machine shop needs prices on black oxide finishing and wants to know who she is allowed to ask, and whether anyone else could do the job. In Anthropic's Claude for Manufacturing plugin, the answer sits in the plant's config profile, the Markdown file that skills read by heading match. Its `### Approved suppliers` table comes from onboarding Step 8, and the `supplier-quote-request` skill reads it for its candidate list.

```markdown
### Approved suppliers

| Commodity | Approved | Notes |
|---|---|---|
| 4140 bar | VEND-3310, VEND-3402 | |
| Black oxide | VEND-5120 | single source |
```

The columns are Commodity, Approved and Notes. In this example black oxide has only one approved vendor, so its row says single source. The mark is recorded so the supplier skills can flag the situation instead of discovering it.